**True or false: test your knowledge of Enterprise Frontier Safeguards**

Each statement concerns Enterprise Frontier Safeguards (EFS) on Claude Models on Google Cloud (Anthropic managed).

**1. EFS is generally available.**
False. It is in beta, offered under your agreement with Anthropic, such as the Internal use only terms, the Commercial Terms of Service and the Service Specific Terms.

**2. Any organization can switch EFS on.**
False. Only eligible organizations can get it, and one that Anthropic hasn't approved must apply first.

**3. Within an EFS workspace, one model can be exempted.**
False. EFS covers every request to every model in that workspace. Applying it to part of your traffic means splitting the traffic across separate workspaces.

**4. The Default Workspace is a valid place to try EFS.**
False. The Default Workspace can't use EFS at all.

**5. EFS is limited to internal use by default.**
True. Offering EFS to your own customers requires Anthropic to approve your company for that.

**6. EFS works alongside the Cyber Verification Program.**
True. Some other Anthropic access programs can't be combined with it, though, so tell your Anthropic account team or Anthropic support which programs your organizations use.

**7. A signed Business Associate Agreement (BAA) makes an EFS workspace suitable for health data.**
False. EFS is not a HIPAA-eligible service and your BAA does not cover it. Protected health information (PHI) must not be sent to a workspace that uses EFS.

**8. A separate non-EFS workspace is the prescribed home for PHI workloads.**
False. Such workloads go in a separate organization that has HIPAA readiness turned on.